**Create Federation Rule (`POST /v1/organizations/federation_rules`)**

Create Federation Rule is a beta Claude API endpoint that adds a federation rule owned by your organization. A federation rule lets an external OIDC identity obtain Anthropic access tokens. The call must be authorized with an OAuth access token carrying the `org:admin` scope. Such a token comes either from a workload identity federation rule or from this CLI command:

```bash
ant auth login --scope org:admin
```

Admin API keys do not work on this endpoint.